`contact_center_messaging:read:admin` and `contact_center_messaging:write:admin` are the two classic OAuth scopes for Zoom Contact Center messaging. The read scope, described as "Get message", is associated with List message history, List email message history and List work item message history. The write scope, described as "send message", has one API, Send a message. Both are listed in the Zoom plugin's oauth skill in anthropics/knowledge-work-plugins.